**MCP Inspector: load testing**

The MCP Inspector, published as the package `@modelcontextprotocol/inspector`, is the reference developer tool for testing and debugging Model Context Protocol (MCP) servers. Among its capabilities is load testing, which comes in two forms: concurrent load and sustained load. A developer who already uses the Inspector to list a server's tools or call one of them can use the same package to put that server under either kind of load. It runs through `npx` with no installation and requires Node.js 22.23.4+, 24.22.1+, or 26.12.1+.